# Accepting Enterprise Admin Console organizations on a managed machine

When a developer signs in to Claude Code through an Enterprise Admin Console organization, an administrator can control which organizations' settings the machine will take. The managed setting for this is `allowedAdminConsoleOrgUUIDs`, available in Claude Code v2.1.336 and later. It is unset by default. Once set, a sign-in to an Enterprise Admin Console organization that isn't listed is refused. Logins through claude.ai or the Claude Console aren't restricted by this key.

The value is either a single UUID string or an array of them:

```json
{
  "allowedAdminConsoleOrgUUIDs": ["xxxxxxxx-xxxx-xxxx-xxxx-xxxxxxxxxxxx"]
}
```

## Placement

Use the machine's MDM policy if it has one, and a managed settings file if it doesn't. Claude Code disregards the key when it appears in HKCU, in server-managed settings, or in the output of a `policyHelper`. It also disregards it in a source where `forceLoginOrgUUID` is set.

## Developers who use keys, tokens, or helper scripts

Two other settings, `forceLoginOrgUUID` and `forceLoginMethod`, block the credentials supplied by `ANTHROPIC_API_KEY`, `ANTHROPIC_AUTH_TOKEN`, and `apiKeyHelper`. If developers in the listed organizations authenticate in any of those three ways, the administrator should set `allowedAdminConsoleOrgUUIDs` and delete both force-login settings.

## What v2.1.337 adds

From Claude Code v2.1.337 onward, the list has a second job. Each claude.ai or Claude Console organization whose server-managed settings should apply in full on the machine needs its UUID in the list alongside the Enterprise Admin Console organizations.